Nested sessions were introduced for local and SSH Code sessions in Claude Desktop v2.42304.0 (2026-10-15); third-party deployments did not have them in that release. Claude can start a task in a separate session, which shows under the original session in the sidebar and reports back to it. In Settings > Claude Code, the user chooses what happens on a request for an unrelated task.